Samir's TypeScript agent runs in auto mode, and some jobs end half done because a tool call was refused. He wants a record of each refusal, and in some cases he wants Claude to know that it may try again.

The Claude Agent SDK's `PermissionDenied` hook handles both. It is a callback that fires when auto mode denies a tool call, including denials made without a classifier verdict. The callback can log the denial, or tell the model it may retry with `retry: true`.

The retry signal has an exception: Claude Code ignores `retry: true` for no-verdict denials. Samir's hook still fires for those, so they appear in his log, but asking for a retry has no effect on them. He registers the callback under the `PermissionDenied` key in `hooks`. The event is TypeScript-only, so the Python SDK doesn't offer it.